**Archive Session (Managed Agents on Amazon Bedrock)**

Archive Session is the beta Claude API endpoint that archives a Managed Agents session on Amazon Bedrock. It uses the HTTP method POST, and its route names the session being archived:

```
POST /anthropic/v1/sessions/{session_id}/archive
```

The caller replaces `{session_id}` with the identifier of one session. On Amazon Bedrock the path begins with the `/anthropic` prefix, followed by `/v1/sessions/`, the ID and the final segment `/archive`. A successful call answers with status 200 and the session object.